A research lab's IT lead has two MCP servers to plan. The first is a helper that a program on one workstation launches as a child process. The second must serve a dozen researchers connecting from different buildings. He needs to decide how each server should communicate.

That decision is the choice of transport, and the Python guide in Anthropic's mcp-builder skill gives selection criteria for the two main ones in FastMCP, the MCP Python SDK's high-level framework. The stdio transport suits command-line tools, local integrations and subprocess execution. The Streamable HTTP transport suits web services, remote access and multiple clients.

The workstation helper is a case of subprocess execution, so it uses stdio, the default, through `mcp.run()`. The shared server involves both remote access and multiple clients, so it uses a call such as `mcp.run(transport="streamable_http", port=8000)`.